**Handoff memo: taking over a self-hosted Claude Managed Agents server**

You are inheriting our self-hosted Claude Managed Agents deployment, so here is what to know before you touch its configuration.

*Getting in.* The product is offered on request, and a new team asks its Anthropic account team for access. If your Claude Console organization was already granted access, there is nothing to request. Sign in to the Claude Console at https://platform.claude.com and switch to that organization.

*Finding the settings.* The server takes its settings from exactly one YAML file, and the file's location depends on how the server is deployed. With Docker Compose, open `compose.config.yaml`, which is in the extracted archive in the same directory as `docker-compose.yml`. With Kubernetes, the YAML is the `server.config` value of the server Helm chart, and you change it through your values file. For an explanation of a common key, read `cma-server.example.yaml` in the archive's top directory, where those keys are annotated.

*Keeping credentials out.* That YAML file is no place for a credential, on either platform. The server has two sources for credentials: its environment variables, and the identity that the cloud attaches to the host it runs on. If you find a credential in the settings file, remove it and supply it from one of those two sources.

*When a documented setting is refused.* You may copy a setting from the self-hosted documentation and find that our server rejects it. The fix in that case is to upgrade the server.